A memory written by one Claude Managed Agents session may not be visible to another session right away, and if the local copy conflicts with the store, the store wins. That behavior applies where memory stores (public beta collections of persistent text documents) are downloaded to `/mnt/memory/<store-name>/` and reconciled periodically by the SDK worker. This download-and-sync model, used in place of a live mount, is how `self_hosted` environments handle memory stores.